**From raw instrument file to delivered outputs in four steps**

At the end of the process, the user receives files accompanied by a summary and usage instructions. Those files were generated one step earlier: Allotrope Simple Model (ASM) JSON, a flattened CSV, and Python parser code meant for data engineers. Generation depends on parsing, done natively by the allotropy library or by a flexible fallback parser, and parsing comes after the instrument type has been auto-detected from the file contents or specified by the user. Detect, parse, generate and deliver make up the workflow of `instrument-data-to-allotrope`, a skill in Anthropic's bio-research plugin.